**Two prefixes to watch in every EFS bucket**

A company serving Claude to its own customers from Google Cloud with Enterprise Frontier Safeguards (EFS, beta) needs to learn about two kinds of item: Safety Cases to review and Safety Notices. Watching for both takes a notification on `review-cases/` and another on `review-notices/`, repeated for each bucket. With buckets for `us` and `eu`, that means four notifications. The mechanism is Pub/Sub notifications, created once `pubsub.googleapis.com` is enabled in the bucket's project:

```bash
gcloud storage buckets notifications create gs://YOUR_BUCKET \
  --topic=efs-cases --event-types=OBJECT_FINALIZE \
  --object-prefix=review-cases/ --project=BUCKET_PROJECT_ID
```

Repeat the command with `--object-prefix=review-notices/`.